Extra delay on each request weighs more on whichever configuration sends more requests. On DRACO, those were the Claude Opus 5.5 runs lacking the time-matters sentence and elapsed-time clock: roughly double the requests for the single agent and about a third more for the team. The reported DRACO time savings are therefore probably slightly inflated. The delay came from an internal safety check that Anthropic applied to agents' tool use in these runs and that customers' Claude API requests don't go through.